An analytical chemist is handed ten designed sequences and asked which chemically risky spots to note before review. The Binder Gauntlet back-tests (`binder-gauntlet/backtests.md` in anthropics/life-sciences) list what their chemical-liability descriptors count.

From the sequence, they count Asn-Gly, Asn-Ser, Asp-Gly, Asp-Ser, Asp-Pro, N-X-S/T sequons and N-terminal Gln, along with their total, and the cysteines. From the structure, they record the Asn-Gly/Asn-Ser/Asp-Gly/Asp-Ser sites that are exposed and those that sit in the interface, Met and Trp that are exposed and in the interface, and cysteines left unpaired.

"Exposed" means relative accessibility ≥ 0.20 in the binder alone, and an interface residue loses at least 1 Å² when the partner is present. Across the 24 reference proteins, the liability motif total ranges from 0 to 9, which is a comparison range and not a pass line.